Source control and SIEM forwarder configuration are two places where Compliance API keys must never be stored, a rule that holds for Console Admin API keys as well as Compliance Access Keys. The stakes are high when a key can destroy data for good. Chats, files, projects and code artifacts can all be permanently deleted by a Compliance Access Key that was created with the `delete:compliance_user_data` scope.